**Before I install anything, is there somewhere I can try Zoom's ready-made Video SDK interface live? Someone mentioned that there are two demo versions.**

They were right. The Zoom Video SDK UI Toolkit, the pre-built, low-code video chat interface powered by Zoom Video SDK, has two live demos, and they are distinguished by SharedArrayBuffer. The demo with SharedArrayBuffer is at https://videosdk.dev/uitoolkit/. The demo without SharedArrayBuffer is at https://videosdk.dev/uitoolkit-no-sab/. Both addresses are listed in the UI Toolkit reference of the partner-built Zoom plugin in Anthropic's knowledge-work-plugins repository.